**Q: I own our Team workspace and I'm tempted to click "Move everything" in Claude Design today. If it goes badly, can I roll it back?**

You can't. A "Move everything" move from standalone Claude Design to Claude can't be undone, so Team and Enterprise owners should check four things first:

- **Roles:** On Enterprise plans with custom roles, confirm that project owners have the permissions they need.
- **Design systems:** Turn this setting on if you want design systems to move.
- **Organization-wide sharing:** Review it, because it affects who can see the work on arrival.
- **Your people:** Tell them before you start.

The warning matters because everyone's standalone copies become read-only, including private ones. While the move runs, people also can't move several projects at once.